Jonas runs a long migration in Claude Code overnight with the retry watchdog on. One subagent hit the Opus weekly limit and kept waiting for it to reset, and the backend developer wants such a subagent to give up within an hour.

The setting for this is `CLAUDE_CODE_RETRY_WATCHDOG_MAX_SUBAGENT_MODEL_LIMIT_WAIT_MS`, which requires Claude Code v2.1.336 or later and has no cap by default:

```bash
export CLAUDE_CODE_RETRY_WATCHDOG=1
export CLAUDE_CODE_RETRY_WATCHDOG_MAX_SUBAGENT_MODEL_LIMIT_WAIT_MS=3600000
```

With the watchdog set, it is the longest time in milliseconds that a subagent's request waits for a per-model weekly limit to reset. On a Fable model, it covers the session and weekly limits too. A reset beyond the cap fails the request at once, unless usage credits have room or couldn't be checked; then it is retried until the cap passes. If `CLAUDE_CODE_RETRY_WATCHDOG_MAX_USAGE_LIMIT_WAIT_MS` is also set, the lower cap applies.